**I assumed the Claude API picks the moment to summarize once I enable on-demand compaction. It never fires. Why?**

With on-demand compaction (beta header `compact-2026-09-04`), nothing fires by itself. Your application sends a separate request with `compaction` set, and it may do so after any completed turn.

To pick the moment, estimate the size of the next request. Add `input_tokens` and `output_tokens` from the last response's `usage`, since the reply gets sent back too, then compare the sum with a limit you choose below the model's context window. In the Python SDK, where `response` is the latest reply:

```python
conversation_tokens = response.usage.input_tokens + response.usage.output_tokens
should_compact = conversation_tokens > COMPACT_AT_TOKENS
```

`COMPACT_AT_TOKENS` is your own constant. With prompt caching on, add `cache_read_input_tokens` and `cache_creation_input_tokens` as well. Compact before the conversation outgrows the window, because the compaction request must still fit.